A fraction of the cost per question, paired with markedly lower accuracy, was the trade recorded in Anthropic's runs on knowledge questions when the baseline was the model one tier below Claude Fable 5.1. That profile suits jobs that arrive in large numbers and produce outputs that can be checked. It does not suit an agent that must work through a long loop. The model with this profile is the smallest one in the Claude lineup.